Coteach, a K-12 math plugin in the Claude marketplace, takes plain language as its input. The user writes an ordinary description of the visual that is needed, and Coteach responds by generating up to four separate math diagrams. Four is the upper limit stated in the plugin's listing, and the results are distinct diagrams.